Strategy, stakeholder alignment, and governance form the solid base that a life sciences organization builds before it runs AI pilots, under the three-step approach Anthropic recommends in its Enterprise AI Transformation Guide for Life Sciences. Building that base is the opening step of the approach, and Anthropic names it "Lay the foundation."